`block_binding`, nested under `thinking` in a Claude API request, holds the `prefix_mismatch_behavior` setting. With the value `"drop_block"`, the API drops thinking blocks that were invalidated when computer use screenshots were pruned (removed) on a model with preserved thinking. The request must also send the `thinking-binding-controls-2026-08-01` beta header and use adaptive thinking:

```json
{
  "thinking": {
    "type": "adaptive",
    "block_binding": {
      "prefix_mismatch_behavior": "drop_block"
    }
  }
}
```

All three belong on the first pruned request and each later one. A `thinking.type` of `"disabled"` or `"between_tools"` is incompatible with `"drop_block"`.